**Getting set up for the Claude API**

*What do I need before my first call to the Claude API? And can I poke at it before writing any code?*

Two things are required: a Claude Console account, at `https://platform.claude.com/`, and a way to authenticate your requests. The authentication method depends on where your code runs. On your own computer, for example, you sign in with the CLI by running `ant auth login`.

To experiment first, open the playground in the Claude Console at `platform.claude.com/playground`. It lets you try the Claude API in your browser before you build an integration.